Pinning inference to one geography is a per-request setting on Claude Platform on AWS. Anthropic uses AWS infrastructure for API requests, model inference and storage of workspace content such as batches, Skills, files, prompts and outputs. Any of those activities might happen outside AWS if the workspace predates September 18, 2026, 00:00 UTC. Whatever the workspace's age, subservices can change with no notice. The parameter that fixes the inference geography for a request is `inference_geo`.